When a sign-in credential on an organization's MCP directory listing is set, rotated or cleared, the Claude Compliance API feed can show what kind of credential was involved, but it does not store the credential's value, the client ID or the name of a header. An entry reads `client_secret`, `client_id`, `header` or `unspecified`. These entries sit in the optional `credential_types` array of the `mcp_directory_server_updated` activity, which GET `/v1/compliance/activities` returns for the authenticated tenant.